**Q: Help. I deleted the wrong Claude Console organization two days ago and my team is not happy. I assume it's gone for good?**

Not yet, since you're still inside the recovery window. Anthropic's Support team can restore the account data of a deleted Claude Console organization within seven days of deletion. The way to get it back is to contact Support and ask them to revert the deletion. Do it now: two of your seven days are used up, and after the seventh day the deletion can't be reversed. If you still plan to delete the other organization, confirm exactly which one it is, notify its users and back up any necessary data first.